`cowork_remote`, `claude_tag` and `claude_projects` are values of `product_surface`, the field that tells which product created a Compliance API remote session (Claude Enterprise only). The first marks Cowork sessions in the cloud, including those started on claude.ai web or mobile and cloud runs of Cowork scheduled tasks. The second marks Claude Tag sessions started in Slack. The third marks sessions in the new projects experience. The field is typed as a string or `null`.